**Q: What fields go in an MCP tool definition? I was told `description` is mandatory.**

It isn't. In the Model Context Protocol (MCP) specification version 2026-07-28, `description` is an optional human-readable account of what the tool does. A tool definition is built on two fields: `name`, the tool's unique identifier, and `inputSchema`, a JSON Schema that defines the parameters the tool expects.

The optional fields are:

- `title`: a human-readable name for display
- `description`: what the tool does
- `icons`: an array of icons for user interfaces
- `outputSchema`: a JSON Schema of the expected output structure
- `annotations`: properties describing tool behavior

Clients MUST treat `annotations` as untrusted unless they come from trusted servers.